An engineering manager has just approved renaming a set of Model Context Protocol (MCP) tools that had spaces and commas in their names. Her ticket says only "change the names in the code", and she suspects the job is bigger.

SEP-986, the MCP proposal on tool name format created on 2025-07-16, names two migration steps that apply here. Tool authors SHOULD update both their documentation and their code to use the new format. The proposal also says that a migration guide SHOULD be provided to help implementers update their tool names. She therefore widens the ticket to include the README, tutorials and sample snippets in which the old names appear.

The proposal has Final status and is preserved as a historical record, so she points her team to the current MCP specification and its changelog for the authoritative naming requirements.